ISO 27001 certification and a customer base of organizations in 60+ countries are the credentials cited on one Claude marketplace plugin page, in the words "ISO 27001 certified, serving organizations in 60+ countries." The page belongs to GIS Cloud, the platform that lets users run mapping, analysis, field app and reporting work by describing it to Claude in plain language.